**Which TypeScript type covers the message that says my session fell out of auto mode?**

It is `SDKStatusMessage`. The TypeScript Claude Agent SDK gives that type to the `system` message with subtype `status` that reports the change. In this case the message has `permissionMode` set to `"default"`.

You get it when a session in auto mode, the `auto` permission mode in which a classifier model allows or blocks the actions it reviews, is switched to a model that auto mode doesn't support, for example through `setModel()` or `applyFlagSettings()`. The session then runs in `default` mode. That mode change needs Claude Code v2.1.299 or later.